**Q: Our old agent code passed `customSystemPrompt` and `appendSystemPrompt`. Why does the Claude Agent SDK for TypeScript seem to have only one prompt field, and why doesn't my agent act like Claude Code anymore?**

Both changes arrived in version 0.1.0 of the Claude Agent SDK for TypeScript. That release merged `customSystemPrompt` and `appendSystemPrompt` into a single `systemPrompt` field to simplify configuration, so `systemPrompt` is the field to use in place of the two older ones.

The same release stopped including the Claude Code system prompt by default, which gave developers full control over agent behavior. Code that depended on getting that prompt automatically no longer received it after the change. If you want the Claude Code system prompt, you have to set it explicitly.